**`WorkloadIdentityCredentials` with Idira SWA: argument names, and where do the values come from?**

For a token-provider setup with Idira Secure Workload Access (SWA) and Workload Identity Federation, the Anthropic Python SDK pattern passes five keyword arguments. `identity_token_provider` takes your function that returns the JWT-SVID, the short-lived identity token from the SWA Agent. The other four are IDs read from the environment:

```python
WorkloadIdentityCredentials(
    identity_token_provider=fetch_jwt_svid,
    federation_rule_id=os.environ["ANTHROPIC_FEDERATION_RULE_ID"],
    organization_id=os.environ["ANTHROPIC_ORGANIZATION_ID"],
    service_account_id=os.environ["ANTHROPIC_SERVICE_ACCOUNT_ID"],
    workspace_id=os.environ.get("ANTHROPIC_WORKSPACE_ID"),
)
```

The rule, organization, and service account IDs use `os.environ[...]`, while `workspace_id` uses `os.environ.get(...)`. Set all four variables on the workload, and hand the object to `anthropic.Anthropic(credentials=...)`.